# Named parameters and `with` constructors in the Anthropic PHP SDK

A named parameter is a PHP argument passed as `name: value` rather than by position. The Anthropic PHP SDK, a client library for the Claude API, uses this syntax for optional arguments, and it has one firm rule: a parameter with a default value must be set by name.

The same style extends to value objects, the SDK classes that hold structured data such as an image source. The recommended way to create one is its static `with` constructor, as in `Base64ImageSource::with(data: 'U3RhaW5sZXNzIHJvY2tz', ...)`, where the dots stand for the remaining arguments. A builder form exists too: `(new Base64ImageSource())->withData('U3RhaW5sZXNzIHJvY2tz')`.

`Anthropic\RequestOptions` shows the pattern in everyday use. Its `with` constructor takes settings by name, and the result goes either to the client, where it becomes the default for all requests, or to a single call.

```php
use Anthropic\Messages\Model;
use Anthropic\RequestOptions;

// Every request from this client: no retries
$client = new Client(requestOptions: RequestOptions::with(maxRetries: 0));

// This request only: a 60-second timeout
$result = $client->messages->create(
    maxTokens: 1024,
    messages: [['role' => 'user', 'content' => 'Hello, Claude']],
    model: Model::CLAUDE_OPUS_5_6,
    requestOptions: RequestOptions::with(timeout: 60),
);
```

The two options can trade places. Passing `RequestOptions::with(maxRetries: 5)` to `create` sets the retry count for that call alone, and `new Client(requestOptions: RequestOptions::with(timeout: 20))` gives every request a 20-second limit. The `timeout` value is counted in seconds. Left unset, a non-streaming request times out after 10 minutes.